**We prototyped with the `ant` CLI worker and are porting to a standalone SDK process. Will shutdown behave the same?**

Not without added code. For Claude Managed Agents (beta) self-hosted workers, the handling of SIGTERM and SIGINT differs by worker type.

The `ant` CLI deals with both signals on its own. It cancels any tool call in flight, posts that call's error result, and marks the work item `stopped`.

The SDK's `EnvironmentWorker` installs no signal handlers. When it runs as its own process, your code has to catch SIGTERM and SIGINT and cancel the worker from that handler. Include this in the port, because a process that gets killed runs no teardown.